**One codebase, two backends: where do I catch schema mismatches?**

*Our service sends structured-output requests to Claude Sonnet 5.6 through both the Claude API and Amazon Bedrock.*

You need handling in two places, because the same rare mismatch is reported in two ways.

Through the Claude API, a Claude Sonnet 5.6 response that doesn't match your schema can come back with the stop reason `schema_enforcement_failed`. The stop reason is the value that says why a response ended. Read it first, and parse the JSON or run a strict tool call only after ruling out that value. Claude Sonnet 5.5 never returns it, so code written for that model needs a new branch.

Amazon Bedrock returns an error for the mismatch instead of that stop reason, so that path needs error handling around the request.